**From unstructured text to a knowledge graph**

String-similarity heuristics are one way to deduplicate entities, and a guide in the `capabilities` directory of anthropics/claude-cookbooks replaces them with Claude-driven deduplication. The same guide gets schema-validated extraction from structured outputs. Starting with unstructured text, it carries the build end-to-end: recognizing named entities, extracting relations, resolving entities, and running multi-hop queries on the resulting graph. Its name is "Knowledge Graph Construction with Claude".